**`SessionStart` hooks: `reloadSkills` and `sessionTitle`**

`SessionStart` hooks in the Claude Agent SDK for TypeScript gained two abilities in version 0.3.152. A hook can return `reloadSkills: true`, which triggers a re-scan of skills. It can also set the title of the session through `hookSpecificOutput.sessionTitle`, as in this fragment of a hook's return value:

```ts
hookSpecificOutput: { sessionTitle: 'Nightly build review' }
```